Sending only the harder requests to a big model can save money solely when the traffic also contains requests that go elsewhere. An evaluation restricted to hard cases removes those, so every request ends up on the big model and the routing step adds overhead with no return. A Claude cost-reduction search therefore prices this design on the full traffic distribution, and treats any projected savings as paper figures until the predictor behind the choice is tested. The component in question is a difficulty router.